**Case study: an agency adds a freelancer on Claude Models on Google Cloud (Anthropic managed)**

A marketing agency runs Claude for twelve clients from one Google Cloud project, with a workspace per client. A workspace groups one client's resources inside the agency's Anthropic organization. The agency hires a freelancer who should work on the Harbor Cafe account and nothing else.

The operations lead first looks in the Claude Console for a way to make the freelancer a member of the Harbor Cafe workspace. That isn't how access works here. On this platform, as on Claude Platform on AWS, members and workspace roles aren't assigned at all. The cloud provider's identity and access management (IAM) controls who can call the API in a workspace.

The next idea is an IAM role, but roles are granted on the Google Cloud project, so the freelancer's role would cover all twelve workspaces. The workspaces separate the clients' resources and place no limit on who reads, uses or manages them. Each request picks its workspace through the base URL, and client separation has been resting on the agency's application supplying the right workspace ID.

To keep the other clients' resources out of the freelancer's reach, the agency keeps Harbor Cafe's resources in a separate project and grants the role only there. That project has an Anthropic organization of its own, so the lead repeats the account setup starting at step 2, enabling the services.

Claude Platform on AWS would have offered another route: IAM policies that limit a principal to one customer's workspace. Even there, a Console session covers the whole organization and some Console pages bypass IAM checks.